It is late in an on-call shift, and Darius, a site reliability engineer, has to halt a job on his company's self-hosted machines. He can let it wind down or cut it off at once. The Claude API's beta Stop Work endpoint covers both, stopping a work item by initiating a graceful or forced shutdown:

```
POST /v1/environments/{environment_id}/work/{work_id}/stop
```

The choice is made in the `BetaSelfHostedWorkStopRequest` object, which has an optional boolean named `force`. Its default is false. When it is true, the work stops immediately without graceful shutdown:

```json
{"force": true}
```

If Darius leaves `force` out, the default of false applies, so an immediate stop happens only when he asks for one.